**Q: I have a few Code sessions going in Claude Desktop. Can Claude bring up one that I started myself next to the current one, or only those that it launched?**

It can open yours too. Claude Desktop v18.19841.1 (2026-12-01) changed split view, where sessions appear side by side, so that Claude in a local session can open your other Code sessions beside it. Before, it was limited to the ones it started.

In Manual, Accept edits and Plan modes, Claude asks you first. Before you agree, keep in mind that opening a session can start it and continue its work, just as when you open it yourself.